**Is there an API call that shows which rate limits my org has for the Messages API? I'd like to read them from a script.**

Yes. The Claude API's beta organization reference includes an endpoint called List Organization Rate Limits. You call it with the GET method at this path:

```
GET /v1/organizations/rate_limits
```

Its job is to list the Messages API rate limits for your organization, so its stated scope is the Messages API and the organization as the unit. Keep in mind that the endpoint is documented under the beta part of the API reference, and the objects documented alongside it carry a `Beta` prefix: `BetaOrganizationRateLimit` and `BetaOrganizationRateLimitValue`.